**The `/api/ui-state/:stateId` endpoints**

`/api/ui-state/:stateId` is the HTTP path for working with one UI state in the email agent demo of the anthropics/claude-agent-sdk-demos repository. A UI state is the persistent data that a custom component displays, and `:stateId` identifies which one. The HTTP method selects the operation:

```
GET    /api/ui-state/:stateId    # fetch UI state
PUT    /api/ui-state/:stateId    # update UI state
DELETE /api/ui-state/:stateId    # delete UI state
```